"Prep call look-ahead" is a use case on Claude Academy that is built on Claude Cowork. It has Claude produce an agenda and the surrounding context for every meeting on the coming week's calendar. Claude Academy lists it as taking about 10 minutes. The steps are to connect tools, set a working folder for the week and paste in one prompt, with the Productivity plugin available as an optional starting point.